**`enabled` on a per-tool entry**

`enabled` is an optional Boolean on per-tool entries such as `glob`, `grep`, `read` and `web_fetch` in `tools.agent_toolset_20260401.configs`, part of the `anthropic_beta_agent` resource (a Managed Agents agent) in the Anthropic Terraform provider. It sets whether that tool is enabled and available to Claude. The value overrides the toolset's `default_config`, the default configuration applied to all tools in the set.

```terraform
tools = [{
  agent_toolset_20260401 = {
    configs = [
      { web_fetch = { enabled = false } }
    ]
  }
}]
```